**Adding an outside account without redoing the existing login**

Olu administers a company's Model Context Protocol (MCP) server, which staff clients already sign in to. Developers want the server to reach users' files in a third-party service, and Olu assumes the client sign-in must be rebuilt.

It does not. The fitting feature is URL mode elicitation, in which the server sends the user to a URL in the browser, for example to complete an external OAuth flow. According to MCP proposal SEP-1036 (created 2025-07-22, status Final), it works within the existing MCP authorization framework, and MCP authorization is not affected. It follows the Security Best Practices on token handling and keeps client-to-server authorization separate from server-to-third-party authorization. Olu leaves the sign-in alone while developers add `elicitation/create` requests with `mode: "url"`.

The proposal is a historical record, so the current MCP specification governs details.